Two networking entries in a ferry operator's dependency manifest need attention once its timetable assistant moves to the `anthropic` Python SDK 1.x. That release replaced `httpx` with `httpx2`, its maintained fork, as the HTTP layer.

The first change is an addition with a condition. The assistant's code now imports `httpx2` to build a custom transport for the Claude client, so the project declares it:

```text
httpx2>=2.0
```

A project whose own code never imports `httpx2` skips this line. The second change is a removal: `httpx-aiohttp` is dropped from the manifest. An environment where it was already installed gets cleaned up with one command:

```bash
pip uninstall httpx-aiohttp
```

When the person doing the upgrade cannot run commands in the operator's environment, the uninstall command goes into the upgrade report beside the install or lock command.